**Are Managed Agents configs throwaway?**

*Chatty question, sorry! I assumed that every time my nightly report job fires I have to define the agent and its sandbox all over again. That feels wasteful. Is it really how Claude Managed Agents works?*

No, both of the configurations that you supply can be reused. The agent config, which holds the tools, skills, model and system prompt, is reusable and also versioned. The environment config, which describes the sandbox, can be reused across several agents.

For your nightly job, the thing that is new each night is the session, meaning one run of the agent. The agent config and environment config carry over. If you later add a second agent, say one that summarizes the reports, it can use the environment that you already have.